The Compliance API has six retention horizons, one per kind of data, and they govern what an integration can retrieve later:

- Activity Feed records last 6 years.
- Chat, file and project content follows the organization's claude.ai retention policy, unless a user deletes it sooner.
- Local session transcripts (sessions on users' machines) last 6 years by default, a finite custom conversation retention period when one is set, or 30 days with HIPAA readiness enabled.
- Remote session transcripts (sessions in the cloud) other than Claude Tag have no default period.
- Claude Tag session transcripts have no default period.
- Content hard-deleted through the API is not retained.